**`first_turn` and `call_tool` in desk_agent**

`first_turn` and `call_tool` belong to `desk_agent`, the auto-claims eval behind the Claude Cookbooks latency cookbook.

```python
first_turn(item, *, prefetch=False, big_pages=False)
call_tool(item, name, args, *, big_pages=False)
```

`first_turn` returns the first user message for a task. With `prefetch`, that message also carries the claim record and, for a quote, page 1 of the estimate. `call_tool` returns a tool's result as a string, and on bad input the string starts with `"ERROR: "`.